voiceflow-build is a skill in the Voiceflow plugin for Claude, listed in the plugin marketplace on claude.com. It is for building or extending Voiceflow agents and playbooks, choosing the right architecture, and connecting routing and tools. Its description also sets a condition on timing: "Use after the user describes what they want to build." The skill covers both new agents and playbooks and additions to existing ones.